After results come in, a researcher has to choose the next experiment. Claude can help with that choice by discussing the results, checking them against papers and scientific databases, suggesting hypotheses that the researcher then refines, and working out the experimental design together. Literature review and manuscript drafting are available too. These abilities belong to Claude Science, the scientific research tools in Claude, which are in beta and need a Pro, Max, Ultra, Team or Enterprise plan.